**New to EFS and reading up. With all those safeguards, is it the place Anthropic intends for protected health information?**

The opposite is true. Do not send protected health information (PHI) to any Claude Platform workspace that uses Enterprise Frontier Safeguards (EFS). There are two reasons: EFS is not a HIPAA-eligible service, and it is not covered under your Business Associate Agreement (BAA) with Anthropic.

The rule doesn't depend on whose data it is. It covers a company's own PHI and also PHI that the company sends on behalf of its customers, which is the case for a platform offering EFS to others. Workloads with PHI have to run somewhere other than an EFS workspace.